When Anthropic has verified the identity of a plugin's developer, the Claude marketplace describes that developer's plugins as Verified, a label shown under the developer tier. Automations.app's bundle of 12 Mastodon Agent Skills, published as Mastodon Posts Skills - Automations.app, holds this Verified tier.